Finding a file that Claude created on a Claude for Government workstation starts with three likely spots. An artifact, meaning an interactive page written by Claude, goes to the user files directory, whose default is `~/Claude`. Other output may sit in a folder the user attached to a Cowork task, or in the working folder that belongs to the task or conversation inside the application data directory. These are examples of where Claude Desktop's Chat and Cowork modes put files on the device.